**Will the Claude Code managed settings file we deploy to employee machines apply to Cowork?**

Only if the file exists in the place where the Cowork session runs. Cowork is the agentic-work tab of the Claude Desktop app, and its sessions are built on Claude Code, so a managed settings file, including any `availableModels` model allowlist in it, is enforced where it has been deployed. Remote Cowork sessions are the case it misses. They run on Anthropic-managed VMs, and a file you pushed to an employee's device is absent from those VMs, so it doesn't govern them.